`/pr-review-toolkit:review-pr` is a command in the PR Review Toolkit plugin, defined in the file `plugins/pr-review-toolkit/commands/review-pr.md` of the anthropics/claude-plugins-official GitHub repository. It runs a comprehensive review of a pull request (PR) by using multiple specialized agents, and each agent focuses on a different aspect of code quality. The plugin bundles 6 review agents in total. A full review, which is the default, is started with no arguments:

```
/pr-review-toolkit:review-pr
```